**Incorrect behavior, test failures, misleading results: a usable cutoff**

Bugs that could cause incorrect behavior, a test failure, or a misleading result get reported; nits like pure style or naming preferences are the only things left out. That split is an example of a concrete reporting threshold for code review. It suits the case where Claude Sonnet 5 must both find and filter issues in one pass, with no later stage doing the filtering. Spelling out the cutoff this way is preferred over qualitative wording, such as asking only for "important" issues.